Naming a subdomain after the integration, as in `claude.example.com`, backfires if it becomes the homepage of a live Sign in with Claude OAuth app (beta). Sign-in then narrows to test users, the people listed for testing in the Claude Console, and other Claude users are shut out. A lookalike spelling doesn't avoid the limit, which covers any homepage hostname that contains or imitates `claude` or `anthropic`.